**Who calls Claude, and who holds the bucket?**

Anthropic needs an answer to both questions when a platform saves storage for Enterprise Frontier Safeguards (EFS, beta) on Google Cloud, and each answer is a project number with its own place in the call. The project that holds a region's bucket is named inside that region's entry, with values copied from Terraform's output:

```python
buckets = {
    "us": {"project_number": "BUCKET_PROJECT_NUMBER", "bucket_name": "YOUR_BUCKET_US"},
}
```

The project that sends requests to Claude goes first in the Python SDK call to the data controls API:

```python
client.beta.organization.providers.google.projects.data_controls.update(
    project_number,
    storage={"type": "enabled", "buckets": buckets},
)
```